Trend 6 of Anthropic's 2026 Agentic Coding Trends Report, "Productivity gains reshape software development economics," is a forecast about timeline compression, meaning shorter development schedules. Anthropic expects it for organizations that intelligently integrate agents into their software development lifecycle. According to the report, this compression affects two things: which projects are viable, and how quickly companies can respond to market opportunities.